**A Verified plugin from Bentley Systems**

When Anthropic has verified the identity of a plugin's developer, the plugin appears in the Claude marketplace with the developer tier "Verified". Bentley Systems Inc. is one developer whose identity has been verified in this way. The label appears on its plugin for working with STAAD.Pro models through the OpenSTAAD API, which is called the OpenSTAAD MCP Server.